To preserve work, a Claude Code background session commits and pushes, and it always finishes by saying where that work lives. A draft PR is opened only if the task calls for it, and git instructions in CLAUDE.md are followed. These rules came with Claude Code 2.1.221, which also stopped forked sessions from working in the original session's checkout: a session made with `/fork` gets its own new worktree.